Kenji's team is phasing in a checker for Claude prompts, raising its share of traffic a little each week. He has been tracking the share in a spreadsheet by hand, and the numbers no longer match what the server receives.

The Compliance API activity feed, `GET /v1/compliance/activities`, can replace the spreadsheet. The checker is the organization's Inference hooks endpoint, and every configuration change is recorded as `inference_hooks_config_updated`. Its `rollout_percentage` field is the percentage, from 0 to 100, of requests and uploads inspected by Inference hooks after the change.

```json
{"type": "inference_hooks_config_updated", "rollout_percentage": 25}
```

This excerpt shows a quarter being inspected. Kenji's script must not confuse null with 0. Null means the update did not change the percentage, so the earlier figure stands, while 0 disables inspection.